**Five misconceptions about the Claude bash tool**

The bash tool (`bash_20250124`) lets Claude ask for shell commands in `tool_use` blocks and read the results in `tool_result` blocks. Each belief below is followed by its correction.

**"Anthropic runs the commands."** The bash tool is client-side. Commands execute in the developer's environment, in a bash session that the application owns.

**"Zero data retention applies without conditions."** The tool is eligible for zero data retention, but restrictions apply to Covered Models. It is separately listed as HIPAA eligible.

**"A file made in bash will be visible to the code execution tool."** It will not. The code execution tool uses Anthropic's sandboxed container, the bash tool uses the application's local session, and no state passes between the two. If a bash command writes `report.csv`, code in the container cannot find it. Applications that enable both tools should prompt Claude to keep track of which environment is which.

**"The API shortens output that is too long."** The Claude API leaves tool results as they are and rejects a request that is oversized. A verbose build or a dump of a large file has to be cut down in application code before it goes into the `tool_result`, for example by keeping the first 100 lines and adding a note with the total line count.

**"Any program installed on the machine is usable."** Programs with a graphical interface are not. The session offers a command line and nothing else, so a task that depends on a GUI application needs a command-line equivalent.